The plugin source in a Claude Code marketplace's `marketplace.json` determines which repository receives a plugin's release tags, the git tags that version constraints resolve against. A `github`, `url`, or `git-subdir` source points at the plugin's own repository, so its author creates the tags. A relative path such as `./plugins/secrets-vault` points into the marketplace repository, so the marketplace maintainer creates them there.